Suppose an integration must pull Claude Code and Cowork sessions from the Compliance API along with chats, files and projects. One key type serves all of these, and it also serves the Activity Feed, users, organization metadata and organization settings. Its only gap among Compliance API endpoints is parts of the Safety Cases API. That key is the Compliance Access Key, which starts with `sk-ant-api01-...` and is made in claude.ai by going to **Organization settings** and choosing **API**.